# Worked Example: Surveying Machines and Disks with the Google Compute Engine Plugin

An engineer has added the Google Compute Engine MCP server from the Claude marketplace. An MCP server supplies tools that Claude can call, and this one, according to its listing, enables users to agentically manage cloud compute infrastructure across both deployment and operations. The engineer wants a picture of what is running before planning a new deployment. The listing publishes tool names without parameters, so the steps below match questions to names.

**Step 1: find the instances.** An instance is a virtual machine. The tool named for enumerating them is `list_instances`.

**Step 2: examine one of them.** For basic information on a chosen instance, the matching name is `get_instance_basic_info`.

**Step 3: see its storage.** `list_instance_attached_disks` is named for the disks attached to an instance. For disks in general, the server has `list_disks`.

**Step 4: look closer at a disk.** Two tools apply here. `get_disk_basic_info` covers basic information, and `get_disk_performance_config` covers the performance configuration.

**Step 5: review the options for a new machine.** Three listing tools are named for these resources: `list_machine_types`, `list_images` and `list_accelerator_types`.

The first four steps concern resources that already exist, which fits the operations side of the listing's description. The fifth looks ahead to deployment. Every tool in the sequence has a name starting with `get_` or `list_`.